`isDesktopExtensionEnabled` and `isDesktopExtensionSignatureRequired` are Claude Desktop managed configuration keys whose effect on plugins changed in v20.10192.0 (2026-12-29). Where tasks run on the user's computer, either key could keep off the MCP bundles that plugins pack, including signed bundles. That took `isDesktopExtensionEnabled` set to `false` or `isDesktopExtensionSignatureRequired` set to `true`. Leaving `isDesktopExtensionEnabled` unset wasn't enough. Where tasks run anywhere else, a different key, `isLocalDevMcpEnabled`, decides.